The BLOCK filter that Anthropic Sandbox Runtime (srt) installs in the Windows Filtering Platform (WFP) is keyed on the `srt-sandbox` account alone, which means no other process on the machine is restricted. It has limits. The filtering engine attributes a connect to the token that was in effect when the socket was created, so a sandboxed thread that puts another token on itself before creating a socket is not recognised as `srt-sandbox`. Traffic that a system service carries on the process's behalf is not matched either.